**More context is always better with AI, right? I was going to write several detailed paragraphs of tone guidance and have Claude Tag remember all of it for our Slack channel.**

For channel memory, where Claude Tag stores what you ask it to remember for a Slack channel, shorter is better. Long entries crowd out everything else that's saved, so several paragraphs on tone would come at the expense of the channel's other rules.

Cut the guidance down to compact rules, such as "headlines use sentence case," and save those with a "remember for this channel" message. When the material really amounts to a full style guide, link the document in the channel or keep it in a connected tool that Claude can read.